**Calling List Organization Rate Limits with curl on the Claude API**

List Organization Rate Limits is called at `https://api.anthropic.com/v1/organizations/rate_limits` and returns your organization's Messages API rate limits. The curl command below authenticates with an `Authorization: Bearer` header built from `$ANTHROPIC_API_KEY`. It also sends `anthropic-version: 2026-10-21`, a header that is optional for this endpoint.

```bash
curl https://api.anthropic.com/v1/organizations/rate_limits \
    -H 'anthropic-version: 2026-10-21' \
    -H "Authorization: Bearer $ANTHROPIC_API_KEY"
```